**Why repository mounting inherits a product-wide HIPAA status**

Every sub-feature of Claude Managed Agents falls under one HIPAA ruling, which is "not eligible." An agent that clones a repository into its sandbox, reads the code, or opens a pull request through the GitHub MCP server is using one of those sub-features. That sub-feature is called GitHub access (beta, header `managed-agents-2026-04-01`), and as part of Managed Agents it is not HIPAA eligible either.